What should an app do with a thinking block that has no summary text, in a Claude API response that ended without any problem? It should treat the gap as a normal possibility, since a clean finish doesn't promise a summary, and its code should accept an empty string in `thinking`. For the next request, the block is returned just like any other thinking block, provided that it carries the encrypted record of the reasoning, the `signature`.